**Output token limit partly spent on thinking you never see**

Part of a request's output token limit can go to thinking that doesn't show up in the Claude API response, and thinking blocks might stop appearing in that response from some point on. One cause is a tool call that either violates its JSON Schema or asks for a client tool missing from the request. These side effects belong to strict tool use, the feature that a developer enables by adding `strict: true` to a tool definition.